**"Build a scheduled repository reviewer" (Claude Cookbook)**

"Build a scheduled repository reviewer" is a Claude Cookbook recipe published on August 26, 2026. It uses the Python Claude Agent SDK (`claude-agent-sdk`) to create a review agent that runs unattended, has read-only access, and sweeps a repository on whatever schedule you choose. Each run ends with a verdict and a list of findings validated against a JSON schema, so a program can read the result by field. The notebook runs the first two review cycles by hand and then puts the same reviewer on a schedule.